The `/summarize` slash command of the research-agent demo, in Anthropic's anthropics/claude-agent-sdk-demos repository on GitHub, includes a part titled Detailed Findings by Topic. Here Claude works through the research notes in `files/research_notes/` one by one, and for each note it gives the topic or subtopic covered, the main findings and the key sources used.